**What a mod returns to draw in Claude Code**

To put something on screen, a Claude Code mod returns a description of it: boxes, text, and controls nested in one another, called an element tree. The return value comes from the mod's hook for `ui.render`, the event fired when Claude Code is about to draw a place such as a pane. Elements are called like functions, with props as the argument and inner content under `children`; JSX is an option in `.tsx` and `.jsx` files once the elements are destructured. The hook obtains them from `$.ui.resolve(e)`.

```javascript
const { Box, Text, Button } = $.ui.resolve(e)
Text({ children: ['This is the first tab.'] })
```